**Q: I replaced the `claude_code` preset with my own system prompt string in the Claude Agent SDK, yet Claude still knows what's in my CLAUDE.md. I thought a custom prompt meant only my text gets sent?**

Your string does replace the system prompt, but CLAUDE.md content doesn't travel in the system prompt. It arrives as a system reminder: a message that Claude Code adds to the conversation during the session, next to the prompts your code sends, to give Claude context.

Since reminders belong to the conversation, swapping the system prompt doesn't remove them. Most of them reach Claude in both setups, whether `systemPrompt` is the `claude_code` preset or a string you wrote. To keep one out, you have to turn it off with its own setting or environment variable.